**Organization default models**

Organization default models were added to Claude Code in version 2.1.196 (June 29, 2026). An admin set the default in the org console. It then appeared in `/model` labeled "Org default" (or "Role default") for a user who had not picked a model personally.